# How to run a first Gmail cleanup with Claude in Chrome

Claude in Chrome is Anthropic's extension for the Chrome browser. It can scan a Gmail inbox, pick out marketing emails, newsletters and automated notifications, and list them for you. You then choose what to delete in bulk, which replaces clicking through messages one at a time.

**1. Install the extension.** Every paid plan includes Claude in Chrome. Add the extension, sign in with your Claude account, and pin it to the toolbar if you want quick access.

**2. Log into Gmail first.** Claude uses your own Gmail session, so you need to be logged in before the Claude in Chrome session begins. From there it can read the content of emails, see who sent them, and check whether you opened them.

**3. Say what to flag and what to spare.** Give both lists, and ask to see the results before anything is removed:

```
Find emails I likely don't need so I can review and bulk delete.

Flag these:
- Promotional emails from retailers/brands
- Newsletters I haven't opened in 3+ months
- Automated notifications (delivered shipping updates, expired calendar reminders)
- Marketing emails from SaaS products

Don't flag:
- Emails from actual people (not automated)
- Anything with attachments
- Anything from [my company domain]

Output: Show me the list organized by sender so I can review before deleting.
```

Replace the bracketed placeholder with your company's domain. The last line sets the format of the list and instructs Claude to wait for your review before it deletes.

**4. Review the list.** Read through the senders, name any you want to keep, and confirm the deletion of the rest.